`amount` and `list_amount` are the two monetary fields on each cost row from `GET /v1/organizations/analytics/cost_report`, the legacy report for Claude Enterprise organizations with a `read:analytics` API key. Both are strings, and both are expressed in fractional cents. `amount` is the figure after discounts and before credits. `list_amount` is the list-price figure, before any discount. A third field, `currency`, gives the currency code and is currently always `"USD"`.